**Checking whether an MCP server is ready in Claude Code**

After adding an MCP (Model Context Protocol) server to Claude Code, you can verify its connection before using it in a session. A server that is ready shows `✔ Connected`. One that gave no response is marked `✘ Failed to connect`, while an attempt that threw an error produces `✘ Connection error`, so the two failure marks point to different situations. These indicators, among others, appear beside each configured server when you run this in a terminal:

```bash
claude mcp list
```